**Claude drafted our impact report and it's good, but foundations, donors and our board all care about different things. Do I have to rewrite it three times myself?**

You don't. Continue the same conversation and ask Claude for stakeholder-specific versions, which tailor the content to each audience while keeping one unified voice. A follow-up prompt like this covers all three:

"Create a foundation-focused version emphasizing measurable outcomes and cost-effectiveness, a donor version highlighting individual stories and community impact, and a board version with strategic insights and operational metrics."

The foundation version then centers on results and value for money, the donor version on people and the community, and the board version on strategy and operations.